Tomasz handles the technical side of his sister's Etsy jewelry shop. Before she adds a tool that helps answer customer feedback, he wants to know which outside service it links to and at what address.

The tool is Review Replies for Etsy, a plugin in the Claude marketplace, and its listing answers him under "What's included." The plugin comes with a connector named Makebox, which connects to this address:

```
mcp.makebox.ai
```

Makebox is the one connection the listing names. The other items under "What's included" are five skills: buyer-follow-ups, handle-bad-review, reply-to-reviews, review-patterns and use-reviews-in-listing. Tomasz can tell his sister that adding Review Replies for Etsy brings in the Makebox connector, pointed at mcp.makebox.ai, alongside those skills for working with her shop's reviews and buyers.